Connecting to Claude in Microsoft Foundry with an API key takes two inputs in the Anthropic SDK's Foundry client: the key, and a location given as a resource name or a base URL. These can come from the environment, since the client picks up its variables on its own if they are set. Put the key in `ANTHROPIC_FOUNDRY_API_KEY` and the resource name in `ANTHROPIC_FOUNDRY_RESOURCE`. In all SDKs other than C#, a full URL like `https://example-resource.services.ai.azure.com/anthropic/` can stand in for the resource name through `ANTHROPIC_FOUNDRY_BASE_URL`.